# How a `bedrock-mantle` client decides where to call and how to authenticate

Before an Anthropic SDK client can reach Claude in Amazon Bedrock, it has to settle two things: an AWS region and a set of credentials. Each follows its own order of precedence.

## Region

The region is part of the address. Requests go to `https://bedrock-mantle.{region}.api.aws/anthropic/v1/messages`, an endpoint that accepts the request body used by the Claude API and streams with standard server-sent events (SSE).

A developer supplies the region in one of two ways: as an argument when the client is constructed, or through the `AWS_REGION` environment variable. When both are absent, the SDKs try `AWS_DEFAULT_REGION`. Java is the one exception to that fallback.

Java also differs in when it looks at the environment. It does so only through `BedrockMantleBackend.fromEnv()`. That call relies on the default AWS Region provider chain, which consults the AWS config file and EC2 instance metadata as well.

## Credentials

Three sources are considered, highest priority first:

1. Credentials passed to the client when it is created.
2. The `AWS_BEARER_TOKEN_BEDROCK` environment variable. It holds a bearer token (an Amazon Bedrock API key), which replaces request signing.
3. The client's AWS credential chain, which includes `AWS_ACCESS_KEY_ID`, `AWS_SECRET_ACCESS_KEY`, and `AWS_SESSION_TOKEN`.

Consider a shell that exports both a bearer token and an access key pair. A client created with no explicit credentials uses the bearer token, because that variable outranks the chain. If the same program passes credentials at construction, those are used and the environment's values are not.